**How to set and manage a DSAR deadline with the dsar-response skill**

These steps follow the deadline management instructions of the dsar-response skill, which belongs to the privacy-legal plugin in Anthropic's claude-for-legal repository and drafts answers to Data Subject Access Requests (DSARs).

1. **Research the deadline now in force.** The skill tells Claude to find the currently operative response deadline for the specific right invoked and for the applicable jurisdictions.
2. **Check for an extension mechanism.** Establish whether one exists, how much extra time it provides, and what notice the data subject must receive for it to be invoked.
3. **Identify when the clock starts.** Receipt is the default, to be verified for each regime.
4. **Cite the law precisely.** Give the controlling statute or regulation with pinpoint references, and note effective dates. The skill's stated reason is that data protection response timelines are amended frequently and new state laws introduce their own clocks.
5. **Compare with the house target.** If the `## DSAR process` section of `~/.claude/plugins/config/claude-for-legal/privacy-legal/CLAUDE.md` records an internal SLA tighter than the legal deadline, use the SLA and note the legal backstop.
6. **Tell the requester how extra time and fees work.** The skill's acknowledgment letter template promises notice and an explanation before the initial deadline if the request proves complex or other requests arrive from the same person at the same time, with the controlling provision cited if the regime allows an extension. The template also states that no fee applies; its alternative wording, which must cite the provision, is that a fee applies only if the regime permits it and the request is manifestly unfounded or excessive.
7. **Send any extension notice early.** The "we need more time" notice should go out well before the first deadline, because, as the skill puts it, day-of extensions look bad.